**It feels wasteful to open a live stream for a Claude Managed Agents session and then ignore it while I page through old events. Why does Go reconnect code do that?**

The stream is doing useful work during that time. Once `client.Beta.Sessions.Events.StreamEvents` has opened it, it buffers live events while `ListAutoPaging` walks through the past ones, so those events are waiting when you begin reading.

For a mid-session reconnect the order is to open the stream, list the history, and only then tail with `stream.Next()`:

```go
stream := client.Beta.Sessions.Events.StreamEvents(ctx, session.ID, anthropic.BetaSessionEventStreamParams{})
defer stream.Close()

seenEventIDs := map[string]struct{}{}
history := client.Beta.Sessions.Events.ListAutoPaging(ctx, session.ID, anthropic.BetaSessionEventListParams{})
for history.Next() {
    seenEventIDs[history.Current().ID] = struct{}{}
}
if err := history.Err(); err != nil {
    panic(err)
}
// now loop on stream.Next()
```

The collected IDs let the tail loop skip events that were already listed.